Seven days of an active Claude Team plan must pass before the team's monthly API credits can be claimed, and the claim is made by a Team Owner or the Primary Owner. This matters to anyone who had claimed monthly API credits on Claude Max or Ultra before upgrading, because moving to Team puts an end to their Max/Ultra link.